**The issuer and the rule in SPIFFE federation**

SPIFFE gives each workload an identity URI, the SPIFFE ID, and SPIRE issues that identity as a signed token called a JWT-SVID. Before the Claude API accepts such a workload through Workload Identity Federation, Anthropic needs a federation issuer, a service account and a federation rule. The Claude Console creates all three in one wizard. It starts on the Workload identity page (`platform.claude.com/keys/workload-identity`), with **Connect workload** and then **Custom OIDC**. The Admin API accepts the same values.

The federation issuer tells Anthropic where the trust domain's signing keys are. In `discovery` mode, the issuer URL is the public address of the SPIRE OIDC Discovery Provider:

```json
{
  "name": "spire-prod",
  "issuer_url": "https://oidc-discovery.prod.example.com",
  "jwks": { "type": "discovery" }
}
```

Anthropic requests `/.well-known/openid-configuration` from that address, then follows the `jwks_uri` in the response to get the keys.

The federation rule decides which tokens map to which service account. It matches two claims. One is `sub`, which holds the SPIFFE ID. The other is `aud`, the audience that spiffe-helper (the sidecar that fetches the JWT-SVID) was configured to request.

```json
{
  "name": "spire-inference-worker",
  "issuer_id": "fdis_...",
  "match": {
    "subject_prefix": "spiffe://prod.example.com/ns/inference/sa/worker",
    "audience": "https://api.anthropic.com"
  },
  "target": {
    "type": "service_account",
    "service_account_id": "svac_..."
  },
  "workspace_id": "wrkspc_...",
  "oauth_scope": "workspace:developer",
  "token_lifetime_seconds": 600
}
```

The rule points to the issuer through `issuer_id` and to the service account through `target`. The new rule has its own ID, which begins with `fdrl_`, and the workload receives that ID in its `ANTHROPIC_FEDERATION_RULE_ID` environment variable.